A computer science student, Mei, is finishing a Windows video chat app for her capstone. She has no special display needs and wants sensible defaults for how the picture is fitted and how sharp it is.

The Windows Video SDK example in the Zoom plugin for Claude (`anthropics/knowledge-work-plugins`) marks one recommended choice for each setting when rendering with the Canvas API, which lets the SDK draw video directly to a window. For aspect ratio it recommends `ZoomVideoSDKVideoAspect_PanAndScan`, a smart crop that it calls balanced. For resolution it recommends `ZoomVideoSDKResolution_Auto`, in which the SDK chooses the resolution. The example uses this pair for both self and remote video, with `hwnd` as the window that shows the user:

```cpp
IZoomVideoSDKCanvas* canvas = user->GetVideoCanvas();
if (canvas) {
    ZoomVideoSDKErrors err = canvas->subscribeWithView(
        hwnd,
        ZoomVideoSDKVideoAspect_PanAndScan,
        ZoomVideoSDKResolution_Auto
    );
}
```